**Attribution statement in the httpx-aiohttp NOTICE.md**

The NOTICE.md that accompanies the vendored (copied-in) httpx-aiohttp library in the Anthropic SDK for Python names the library, its version 0.2.0, its copyright holder Karen Petrosyan and its BSD-3-Clause license. It then limits what that credit means: "Attribution here records provenance only. Nothing in this SDK is endorsed or promoted by the authors of httpx-aiohttp."